`networkPolicy.egress.mcpServers` names the MCP servers that the proxy may reach when the egress policy of the Claude Enterprise MCP tunnel Helm chart is on. It's a top-level value in `values.yaml`. A server missing from it can leave the proxy logging `upstream connection failed` or `DNS lookup failed`. Take care when the list is empty: by default a rule allows all pods in the release's namespace, and the first entry you add ends that rule. Add your other servers in the same edit.